**Authenticating with a token rather than an API key**

An Anthropic API key is not the only credential that can run Claude Code in a GitHub Actions workflow. A Claude Code OAuth token works as an alternative, stored as a secret and referenced in the step:

```yaml
claude_code_oauth_token: ${{ secrets.CLAUDE_CODE_OAUTH_TOKEN }}
```

This line takes the place of `anthropic_api_key` in a step using the Claude Code Base Action, `anthropics/claude-code-base-action`. The input that accepts the token is `claude_code_oauth_token`.